**User profile creation for Linked billing**

A user profile is a record in your own Claude organization that stands for one of your customers. In Linked billing, a beta feature of Claude Platform OAuth, you create one profile for each Claude organization that will link to your app. The create request sends a name and `reference_id`, which holds your own ID for the customer. When the customer already has a profile in your organization, skip creation; an existing profile can be linked unless it's archived.